**Q: I'm new to this. What was the "analysis tool" in Claude.ai supposed to be, in simple terms?**

Anthropic's own shorthand was "a built-in code sandbox." In its October 24, 2024 announcement, the company described the analysis tool as a place inside Claude.ai where Claude can do complex math, analyze data and iterate on different ideas before it shares an answer. In practice that meant Claude wrote JavaScript code and ran it, so it could try an approach and revise it ahead of replying. Anthropic announced on November 5, 2025 that the analysis tool was being replaced by more powerful code execution capabilities.